For a quarterly review, Rafael keeps a spreadsheet of the Claude workflows in use at his property management company. He updates it by asking around, and it is always out of date.

As an Owner on a Claude Team plan, he already has this list, and Enterprise organizations have it too. The "Inventory" tab in Organization settings > Plugins & skills shows every skill and plugin that has been approved for the organization library. It also lists skills and plugins that users created or shared, which are the ones his spreadsheet tends to miss.

To narrow the view to only his organization's items, Rafael sets the Source filter to "Your organization." Submissions still awaiting a decision are reviewed elsewhere on the same page, under the "Requests" tab.